Six million input tokens plus two million output tokens come to $160 at $10 and $50 per million, and to $80 once the Batch API halves both rates. Where prompt caching is involved, writing a million tokens costs $12.50 for the 5-minute cache or $20 for the 1-hour cache, and reading a million back costs $1. These figures are the prices of Claude Fable 5, Anthropic's legacy Fable model (`claude-fable-5` on the Claude API).